**The role of the OpenTelemetry exporter with the Anthropic SDK**

An OpenTelemetry exporter is the component that sends spans, the records of traced operations, to an observability platform. When you trace the Anthropic SDK with OpenTelemetry, that exporter belongs to your application. The work is divided in two: the SDK emits the spans within your application, and your application's exporter then delivers them to the observability platform you use.